Effort, the main control over how much Claude Sonnet 5.5 thinks, can be changed during a conversation in two ways with different caching results. A new top-level `effort` value between requests invalidates the prompt cache. A per-message effort change, which is in beta, leaves the cache in place, and the level it sets applies to all later turns until a further change replaces it. Per-message changes work only with adaptive thinking. Combined with the `between_tools` thinking setting, which runs the model without up-front thinking, they return a 400 error.